**Dropping the extra reload step after adding a plugin**

Dana, a data analyst, keeps a sticky note on her monitor: after turning on an add-on in Claude Code, run the reload command, or the add-on will seem to be missing. Her colleague, who works in VS Code, restarts his session for the same reason.

Claude Code 2.1.268 (September 10, 2026) made both habits unnecessary. In the `/plugin` menu, installing, enabling or disabling a plugin began taking effect when the menu is closed, so `/reload-plugins` was no longer needed afterwards. Dana opens `/plugin`, makes her change, closes the menu and carries on.

In the VS Code extension, the Manage plugins dialog began applying installs, enables, disables and uninstalls to open sessions without a restart. The VS Code change named uninstalls as well, while the `/plugin` change named installing, enabling and disabling.